A Microsoft Entra administrator looking for Claude's Microsoft 365 connector should expect two entries, not one. Open the Microsoft Entra admin center and go to **Enterprise applications**. The application type filter can hide the server app from the list, so clear that filter when the app seems to be missing. The entries to look for are named **M365 MCP Client for Claude** and **M365 MCP Server for Claude**.